Two pieces of a dog-grooming booking product need Claude: a backend on an AWS server, and a ten-line Python script that the owner runs to draft reminder texts. Setting up AWS request signing for the small script feels excessive.

Claude Platform on AWS, the Anthropic-operated service on AWS infrastructure, accepts two forms of authentication. The backend suits SigV4 signing, where the client resolves AWS credentials itself. Where SigV4 isn't practical, such as in a browser or a simple script, a short-term API key works. Mint it with the token-generator package for your language and pass it as `api_key`. It is valid for at most 12 hours, and less if the requested duration or underlying credential ends sooner.

```python
from anthropic import AnthropicAWS

client = AnthropicAWS(api_key=short_term_key)  # minted with the token-generator package
```

`AWS_REGION` and `ANTHROPIC_AWS_WORKSPACE_ID` must still be set.